**Logging why an agent ended before finishing (Managed Agents, Rust)**

When a run in Claude Managed Agents (beta) ends sooner than expected, the log should record the cause and not only that the session went idle. A refusal, for instance, is such a cause. The Rust SDK supplies it on the `SessionStatusIdle` event through the optional `stop_details` field, whose `kind()` method returns the cause. Check the field before breaking out of the loop.

```rust
// idle comes from a SessionStatusIdle event
if let Some(details) = &idle.stop_details {
    eprintln!("Session {} ended early: {}", session.id, details.kind());
}
if idle.stop_reason.kind() != "requires_action" {
    break;
}
```